**Q: What are my options for proving I'm 18+ on Claude?**

Three methods are accepted for confirming your age on Claude, Anthropic's consumer product:

- **Facial age estimation:** you take a selfie, and the verification provider's technology estimates how old you are.
- **ID verification:** you photograph an identity document, such as a passport, and upload the picture from your device.
- **Yoti's Digital ID app:** if you already have the app, you share a verified "over 18" attribute from it.

Available options may vary, so you might not be offered all three. The check runs through one of Anthropic's third-party providers, Yoti or Persona.